The Configuration Interaction Audit is stage 3 of the attack-surface-analysis skill's pipeline in the Claude Security plugin for Claude Code. It examines a target program's runtime configuration options, meaning those set in a config file or on the CLI, and looks for dangerous combinations of them. Bug hunting is not this stage's job. If Claude comes across an individual vulnerability while auditing, that discovery counts as a byproduct of the work rather than its goal.